**We run Haiku, Sonnet and Opus executors. Which of them benefit from a "go ask the advisor" message?**

Of the three, only Haiku showed a measured gain. The advisor tool (beta on the Claude API) lets the executor, the model doing the task, consult a stronger advisor model. A nudge is a user message reminding it to do so. Anthropic's tests of task pass rates found:

- **Claude Haiku 4.5:** up by roughly 7 percentage points.
- **Sonnet executors:** no measurable change.
- **Opus executors:** a slight decline, so do not nudge them.

Nudging Sonnet is still possible, but timing matters. Measure the turn at which it normally first calls the advisor, and if it already calls reliably from that turn, place the nudge later.